**A higher score that doesn't count**

An eval number going up is insufficient to call a change to a Claude-powered app a win. The change also has to respect the constraints that the user set out ahead of the hill-climbing rounds, including which parts must be left alone. When a gain comes from modifying one of those parts, it is disqualified. The failure mode is called editing off-limits content.